**Q: I'm mapping out the Claude for Manufacturing workflows. I figured the inquiry goes through `customer-inquiry-intake`, then `data-consolidate`, then into quote-build. Is that the sequence?**

Not quite. The quote-build skill does depend on both of those skills, but it takes them as two independent inputs, "not a pipe from one through the other." The output of `customer-inquiry-intake` does not pass through `data-consolidate` on its way to the quote, and the reverse does not happen either. As for placement, the skill's own chain position lists it as the final step of Chain 1, RFQ to quote. On your map, `customer-inquiry-intake` and `data-consolidate` should each feed quote-build separately.